**Q: How do I make some fields mandatory and others skippable when my MCP server asks for contact info?**

Put the mandatory names in the `required` array and omit the rest. These are form-mode parameters for `elicitation/create`, the request an MCP server (specification 2026-07-28) uses to gather non-sensitive input through the client:

```json
{
  "mode": "form",
  "message": "Please provide your contact information",
  "requestedSchema": {
    "type": "object",
    "properties": {
      "name": { "type": "string", "description": "Your full name" },
      "email": { "type": "string", "format": "email", "description": "Your email address" },
      "age": { "type": "number", "minimum": 18, "description": "Your age" }
    },
    "required": ["name", "email"]
  }
}
```

Three fields are defined, but only `name` and `email` are required. Because `age` is absent from that array, it is optional, though its schema sets a `minimum` of 18.